**Q: Why is DC flagged browser-only in the fraud-detection skill's Medicaid scrape checklist, and what does its policy consist of?**

`STATES.md`, in Anthropic's anthropics/healthcare repository, notes that dc-medicaid.com returned a DNS SERVFAIL at crawl time. The District of Columbia was therefore marked browser-only, and its document IDs came from cache. The policy of DHCF, the agency named in that row, has two parts: about 15 per-type MMIS billing manuals, addressed as `getDocument/<id>`, and DCMR Title 29 rulemakings hosted on dhcf.dc.gov. The row records two further points about coverage. Non-emergency medical transportation (NEMT) is brokered, with MTM named as the broker, and DC has no standalone Lab manual. The checklist counts 17 PDFs for DC.